Which models can receive a system message that lasts a single turn? The same ones that support any `role: "system"` entry inside the Claude Messages API `messages` array: `claude-fable-5-2`, `claude-mythos-5-2`, `claude-fable-5-1`, `claude-mythos-5-1`, `claude-fable-5`, `claude-mythos-5`, `claude-opus-5-6`, `claude-opus-5-5`, `claude-opus-5`, `claude-sonnet-5-6`, `claude-sonnet-5-5`, `claude-haiku-5-5` and `claude-opus-4-8`. The supported platforms are identical too. This one-turn variant, the turn-scoped system message, is in beta, so each request using it needs the `mid-conversation-system-clear-at-2026-08-21` beta header.